An agency has finished analyzing a client's outdated Zoom SDK integration, and the account's delivery lead has to decide what to hand over. The client's engineers will carry out the upgrade themselves and want to know how to back out if something goes wrong.

The last of eight steps in the SDK Upgrade Workflow, a reference file of the partner-built Zoom plugin in the anthropics/knowledge-work-plugins repository, is producing the final upgrade package. It delivers five items:

- Step-by-step upgrade matrix
- Per-hop code/config change list
- Deprecated-to-replacement map
- Risks and rollback notes
- Final target-state checklist

A hop is one planned jump between SDK versions, so the change list tells the engineers what to edit at each jump. The rollback notes answer the client's question about backing out, and the checklist covers the target state.